**Q: The Together AI Skills plugin only handles chat and image generation, right? Nothing for fine-tuning or GPUs?**

No, its scope is wider than that. Together AI Skills, a Claude marketplace plugin that supplies Agent Skills for the Together AI platform, does cover serverless chat completions along with image and video generation. According to its listing, it also covers fine-tuning, batch inference, evaluations, and sandboxes. On the infrastructure side, the listing names dedicated endpoints and GPU clusters. Both of the things you asked about, fine-tuning and GPU clusters on Together AI, are therefore within the plugin's stated coverage.